Once new proxy or address settings have applied on a Kubernetes deployment of self-hosted Claude Managed Agents (upgrading from 0.16.0 or earlier), bring things back in a fixed order. Each environment's dispatcher, the sandbox manager that you stopped for the change, goes first. Workers of your own and clients follow at the end. One replica per dispatcher is set with the command below, where the namespace is the only part that varies between environments:

```bash
kubectl -n cma scale deployment cma-dispatcher --replicas=1
```